Shift-swap decisions at a call center go out as two-line text messages, so the developer intends to cap Claude's output at roughly two lines' worth of tokens. Reaching each decision, however, means checking overtime totals, skills and coverage gaps.

That cap ignores thinking, the reasoning Claude does before it writes its answer. On the Messages API, thinking counts toward `max_tokens`, so the one limit has to cover the reasoning as well as the message the staff will read. A short answer doesn't imply a small limit, and hidden thinking text still counts.

This Python request leaves room for both:

```python
response = client.messages.create(
    model="claude-opus-5-6",
    max_tokens=16000,
    thinking={"type": "adaptive"},
    messages=[{"role": "user", "content": prompt}],
)
```

Here `client` is `anthropic.Anthropic()` and `prompt` holds the swap request along with an instruction to reply in two lines.